**Checking customer-owned storage region by region**

To learn whether your Cloud Storage bucket is unset, being verified, applied, stuck or suspended in a given region, call the beta Claude API endpoint Get Google-Managed Project Data Controls, which covers Claude on Google Cloud's Agent Platform. Those five states appear as the `type` values `not_configured`, `pending`, `active`, `failed` and `suspended`. Expect gaps, because regions that your organization isn't offered may be absent, and expect growth, because Anthropic may introduce more regions. When the `storage` control is enabled, these entries sit in its `status` map under each region's code.